# Troubleshooting: looking for a model that takes cloud sandboxes out of beta

**Symptom.** A developer using Claude Managed Agents cloud sandboxes (the isolated Linux containers that sessions get from a `type: cloud` environment) switches an agent from `claude-haiku-4-5-20251001` to `claude-opus-5-6`. The hope is that another model makes the feature part of the standard API, so that the beta header can be dropped.

**Cause.** Cloud sandboxes are in beta on every model. Both of those models are supported, and neither changes the status. The API that supports cloud sandboxes is the Managed Agents API, and its availability has no per-model split:

| API | Status | Models |
| --- | --- | --- |
| Managed Agents | Beta | All models |

**A second attempt that gives the same result.** Changing the platform leaves the status alone too. Cloud sandboxes can be used from the Claude API, from Claude Platform on AWS, and from Claude Models on Google Cloud (Anthropic managed). The table above applies identically to the three, so each one offers the feature in beta.

**Fix.** Keep the required beta header, `managed-agents-2026-04-01`, whichever supported model the agent uses. On Claude Platform, a beta header is the means of reaching experimental features and new model capabilities before they become part of the standard API. For cloud sandboxes the header is required, so it belongs in the integration alongside the environment ID.

**What to record.** Note the feature as beta in the project's dependency list, and select the model and the platform on other grounds, since every supported combination has the same beta status.